**Q: I keep seeing "client assertion" in the Linked billing setup. What is it, and who creates it?**

A client assertion is a short-lived JWT, and your own identity provider issues it to your back end. It comes up in Linked billing, the Claude API beta where customers pay for Claude usage in your product through their own organization.

Its purpose is proof of origin. When your back end makes a request to `auth.claude.com`, Anthropic's authorization server, it sends the assertion to show that the request really comes from your OAuth app. The app's client ID can't do that alone, since it is public. You configure which tokens count on the app's **Client authentication** tab in the Claude Console.